An upgrade to a newer Claude model, when done to save money, comes with three follow-up steps because it is still a migration. First, handle the breaking changes of the target model. Second, run the prompt audit again, reviewing prompts, skills and tool descriptions. Third, repeat the effort sweep, which tests the workload at several effort settings, beginning at the new model's default rather than at the level the old model used.